A telehealth startup's new C++ hire, Priya, has been asked to add live video to a Windows desktop app. She opened Zoom's class list, found many interface names and could not tell which one to begin with.

The Zoom plugin for Claude, kept in the partner-built folder of Anthropic's knowledge-work-plugins GitHub repository, includes an API reference for the Zoom Video SDK for Windows at `skills/video-sdk/windows/references/windows-reference.md`. It gives https://marketplacefront.zoom.us/sdk/custom/windows/ as its origin.

That reference describes the SDK as an API hierarchy five levels deep. Its advice for finding a way through is to start from `IZoomVideoSDK`, the singleton entry point, and follow return types. Priya therefore begins at `IZoomVideoSDK`, sees that `getSessionInfo()` returns an `IZoomVideoSDKSession*`, looks up that interface next, and finds that its `getMyself()` leads one level further to an `IZoomVideoSDKUser*`.